**Tokens mean nothing to me yet, but I can count characters and words. How do I translate Claude Mythos 5.1's context window into those?**

The context window of Claude Mythos 5.1 is 1M tokens. On the current tokenizer (the component that splits text into tokens), introduced with Claude Opus 4.7, that is roughly 2.5M Unicode characters or about 555k words. A text of 1.25M characters would take up around half the window.

Older estimates give different numbers. Models before Claude Opus 4.7 fit about 750k words into 1M tokens, and another common figure puts 200k tokens at roughly 150k words. For Claude Mythos 5.1, plan with the 555k-word figure and treat it as approximate. The model is available to verified organizations only.